**Which parts of an async Claude Managed Agents app need to stay non-blocking when the session tool runner is involved?**

Two places: your `approve()` function, which decides paused tool calls, and the async tools that the runner executes. In this Python pattern the runner from `client.beta.sessions.events.tool_runner` works beside your async event loop, and neither piece of your code may block. Move blocking work into `asyncio.to_thread`:

```python
import asyncio

from anthropic import beta_async_tool

@beta_async_tool
async def run_tests(test_path: str) -> str:
    return await asyncio.to_thread(run_suite, test_path)
```

`run_suite` stands for your own synchronous function. Give `approve()` the same treatment if it does something blocking, such as waiting for a person's answer at the terminal.